**Q: I'm new to this. We already have a CI workflow with lint and deploy jobs. Can I just add the Claude Security scan in there, and does checkout need anything special?**

Give the scan its own workflow. Anthropic's rules for the Claude Security GitHub Action say to keep unrelated steps and jobs in another workflow, for two reasons: the action changes the runner, and it trusts earlier runs of its own workflow. Your lint and deploy jobs should stay where they are, and the scan goes in a separate file, such as `.github/workflows/claude-security.yml` for pull request reviews.

Checkout does need one setting. Give every `actions/checkout` step `persist-credentials: false`. The rule covers all of those steps, so a workflow with two jobs that each check out the code needs it in both.